A ticket on a home-renovation advisor's board reads: "Strip the model's earlier reasoning from saved chats so declined ones can be resent, then swap the model name." The chats were processed in bulk, and some were turned down.

The ticket has the work backwards. When a request refused in a Claude Message Batch (a `succeeded` result with the stop reason `refusal`) goes to a second model, thinking blocks can stay in the message history. No stripping step is needed.

Swapping the model name and nothing else is the incomplete half. The request's settings must fit the second model, so the developer checks them and adjusts whatever doesn't fit before resending. Anthropic's list titled "Settings to change in your own retry" names the fields to check. Since batches have no server-side fallback, the advisor's own retry code makes these changes.